**I'm generating hillclimb `state.json` myself. What data controls whether a cell gets heat-tinted?**

The `significant` boolean inside the variant's `paired` field. In schema `hillclimb/v2`, `paired` is nested first by split and then by metric id, and each leaf is a `PairedDelta`: a per-case comparison of the variant with the baseline.

```json
{
  "id": "v1",
  "paired": {
    "test": {
      "correct": { "mean": 0.02, "ci_lo": -0.03, "ci_hi": 0.07, "n": 40, "significant": false }
    }
  }
}
```

`significant` is true when the confidence interval excludes zero. This interval spans zero, so the delta is within noise and the renderer leaves the cell neutral. The remaining numbers stay in the file for audit.